Asked who decides when a legal check turns up trouble, a head of product at a software company answers, "Decides what, exactly?" The cold-start-interview skill of Anthropic's ip-legal plugin, from the claude-for-legal repository, names the choices so that the question is concrete.

For a trademark clearance conflict, which is a meaningful hit on a proposed mark, the options are to file, change the mark, or clear it with a consent agreement. For a GPL-family copyleft dependency in a product the company distributes, the options are to remove it, open-source the product, or re-architect. A freedom-to-operate (FTO) blocker is a patent the product plausibly reads on, and there the interview lists candidate deciders instead of remedies: engineering, product, or the GC (general counsel). The head of product can then name an owner for each decision.